**Is there a trick for making an agent explain what it did?**

*Beginner question. I'd like each Claude Managed Agents run to leave me a short account of its steps so that I can debug it. Where would I ask for that?*

Ask in the agent's system prompt. For debugging Managed Agents (beta, header `managed-agents-2026-04-01`), add logging instructions there that tell the agent to summarize two things: what it did and what it found. The wording is yours to choose. One example:

```text
When you finish the task, summarize the actions you took
and what you found.
```

Read that summary alongside the session's other debugging signals, namely the `session.error` events that report errors and the tool results that show failed calls.